**Q: Doesn't a LlamaIndex ReAct agent just forward my exact sentence to the retrieval tool? A "compare X and Y" prompt seems useless against an index that only knows X.**

For a comparison, the agent writes its own sub-question for each tool. In the Claude Cookbook's LlamaIndex ReAct agent tutorial (Python, March 2, 2024, configured with Claude Opus 5.5), the user asks, "Compare and contrast the revenue growth of Uber and Lyft in 2021, then give an analysis". That sentence was not passed on verbatim. Each company's 10-K query engine received a question about that company alone:

```
Action: lyft_10k
Action Input: {"input": "What was Lyft's revenue growth in dollars and percentage in 2021 compared to 2020?"}

Action: uber_10k
Action Input: {"input": "What was Uber's revenue growth in dollars and percentage in 2021 compared to 2020?"}
```

The wording "in dollars and percentage" and "compared to 2020" came from the agent, not the user.